People who installed Claude Code through Homebrew or WinGet can have the tool run its upgrade command for them. The upgrade happens in the background, and the user sees a prompt to restart. This behavior came with release 2.1.129 and takes effect on those two installation types only when a variable is set, namely `CLAUDE_CODE_PACKAGE_MANAGER_AUTO_UPDATE`.